An application on Claude Haiku 5.5 can use the `computer_toolset_20260801` computer use toolset and still have fine-grained streaming for its own tools, but the streaming has to be requested per tool. Leaving the `fine-grained-tool-streaming-2025-05-14` beta header on a request that has a toolset entry causes a 400 error. The replacement goes on each user-defined tool that needs the behavior, and it is `eager_input_streaming: true`.